Speakers from Moody's, RBC Capital Markets, The Carlyle Group and Amwins appear in an on-demand claude.com webinar in which executives at financial institutions and Anthropic partners recount their AI adoption experiences. The same program presents the views of Anthropic's leadership on where AI in financial services is heading. Its title is "Advancing Claude for Financial Services."